Changing the child fare rule in a ferry kiosk's code should have been a direct edit. The coding agent, built on Claude Fable 5, instead kept the old rule behind a toggle, added a compatibility wrapper and re-checked values that an internal function had just produced.

A few prompt lines set where defensive code belongs:

```text
Don't add error handling, fallbacks, or validation for scenarios that cannot happen. Trust internal code and framework guarantees. Only validate at system boundaries (user input, external APIs). Don't use feature flags or backwards-compatibility shims when you can just change the code.
```

System boundaries are the places where outside data enters. For the kiosk, those are what a passenger types and what the payment provider's API returns, and validation stays there. The ban on flags and shims has a condition: it applies when the code can simply be changed, as this fare rule could.